**Override or lift: comparing two ways past `iam.allowedPolicyMemberDomains`**

The setup file for customer-owned storage in Enterprise Frontier Safeguards (EFS), a beta feature, needs two things from your Google Cloud organization's policies. They must let the file create its resources, and they must let it give Anthropic access to the bucket. Confirm both before you apply.

The second need runs into trouble when the bucket's project falls under `constraints/iam.allowedPolicyMemberDomains`. Its entries are whole organizations, so it has no place for the individual accounts that the setup requires: seven Anthropic service accounts and the project's own Cloud Storage service agent. You have two options.

| | Override | Lift and restore |
| --- | --- | --- |
| First step | Enforce `constraints/iam.managed.allowedPolicyMembers` on the project, listing your own organization and the required accounts | Take `constraints/iam.allowedPolicyMemberDomains` off the project |
| Second step | Override `constraints/iam.allowedPolicyMemberDomains` | Apply the setup file |
| Third step | Apply the setup file | Put the constraint back |

Lifting and restoring is known as forcing account access. It comes with a standing duty: whenever a later apply adds or replaces a grant, you remove the constraint and restore it again. A team that picks this option should record that step wherever it keeps the Terraform file.

With the override, order and content matter. Enforce the managed constraint first, and include your own organization in it along with the accounts.

Both options change a policy, so plan for the delay. A policy change can take up to 15 minutes to take effect.